A backend developer has been told by her team lead to produce a list of the cryptography their service relies on, and she wants the list itself to say how complete it is, so that nobody reading it later mistakes a partial result for a full one. Qrp, a plugin in the Claude marketplace, is built around that concern. Its listing describes it as "A local cryptographic inventory for developers and AI agents that carries verifiable coverage and its own limits inside the CBOM." The CBOM is the inventory document; according to that description, the coverage and the limits travel inside it rather than in a separate note. The tool is local, and it is aimed at both developers and AI agents. She can find it at claude.com/marketplace/plugins/qrp and install it from the page's "Add to Claude" link.